**Preventing misuse of a skill and handling complex workflows**

To prevent misuse and keep expectations realistic, a skill author should state what the skill cannot do. For complex workflows, the remedy is splitting them into discrete phases, each with clear inputs and outputs, and correct usage is best shown through concrete examples. Further guidance can come from additional reference files and assets. Anthropic gives this advice in "How to create Skills," where it concerns the main instructions of SKILL.md, the file that defines a custom skill for Claude.